Token spend on an appliance repair assistant spikes on certain days. The logs trace it to customers sharing links to enormous single-page product support sites. The developer's stopgap is a hand-kept list of known oversized pages, which never catches new ones.

The web fetch tool, which retrieves page content for Claude, has a parameter for this: `max_content_tokens`. It protects against inadvertently fetching large content that would consume excessive tokens. The protection matters because fetched content entering the conversation context is billed at standard token costs.

In the Messages API, set it on the tool definition:

```json
{
  "type": "web_fetch_20250910",
  "name": "web_fetch",
  "max_content_tokens": 10000
}
```

The value 10000 is this developer's own choice. Pick a limit that suits your use case and budget. For scale, an average 10 kB webpage takes about 2,500 tokens and a large 100 kB documentation page about 25,000.